The analytics team at Dana's publishing company just got its own workspace in the Anthropic organization. Dana, who writes the company's admin tooling in Go, has to see which workspaces an existing federation entry is tied to and attach the new one.

The Anthropic Go SDK nests this under the rule: `client.Organization.Federation.Rules.Workspaces`. Its `List` method sends GET /v1/organizations/federation_rules/{federation_rule_id}/workspaces with an `anthropic.OrganizationFederationRuleWorkspaceListParams` query and returns `*pagination.PageCursor[anthropic.FederationRuleWorkspace]`. Its `Add` method sends POST to the same path with an `anthropic.OrganizationFederationRuleWorkspaceAddParams` body and returns one `*anthropic.FederationRuleWorkspace`. In both calls the string argument after the context is the federation rule ID.

```go
page, err := client.Organization.Federation.Rules.Workspaces.List(ctx, federationRuleID,
	anthropic.OrganizationFederationRuleWorkspaceListParams{})
if err != nil {
	return err
}
// body is an anthropic.OrganizationFederationRuleWorkspaceAddParams
added, err := client.Organization.Federation.Rules.Workspaces.Add(ctx, federationRuleID, body)
```